**`tool_use` comes in, `tool_result` goes out**

`tool_use` names the block in which Claude makes a tool call, and `tool_result` names the block in which the application answers one. These two block types are what tool use in the Claude Messages API works with. The application's role differs for each: it reads `tool_use` blocks from Claude's response, and it formats `tool_result` blocks itself. A result points back to its call through the `tool_use_id` field and holds its output in `content`.